**How to derive realized per-token rates from the Usage and Cost Analytics API**

A Claude API cost audit normally takes its rates from Anthropic's Pricing page. If that page cannot be fetched, an organization with access to the Usage and Cost Analytics API can compute the rates it effectively paid. The method divides dollars spent by tokens consumed, using two report endpoints.

1. Choose one date range for both reads. Put the start and the end on UTC midnights.
2. Look at the `data_refreshed_at` value that each endpoint has returned. Take the earlier of the two, and set `ending_at` at or before it.
3. Read `GET /v1/organizations/analytics/usage` for token counts, grouped by `model` and `service_tier`. Where prices vary by `context_window`, `speed` or `inference_geo`, group by those dimensions too.
4. Read `GET /v1/organizations/analytics/cost` with the same groupings, and add `token_type`. Every `token_type` value is spelled the same as the `/usage` field it pairs with, so the join needs no lookup table.
5. Divide each cost row's `amount` by the matching token count. The `amount` is expressed in cents, so the quotient is cents per token.

The grouping parameters for the simplest case look like this, before the date range is added:

```
GET /v1/organizations/analytics/usage?group_by[]=model&group_by[]=service_tier

GET /v1/organizations/analytics/cost?group_by[]=model&group_by[]=service_tier&group_by[]=token_type
```

The range itself is given by `starting_at` and `ending_at`, and it must be identical in both requests. These calls read reports and do not invoke a model, so they consume no tokens.